**Access request review: a new operations engineer**

*Request.* An engineer who supports one workspace on Claude Platform on AWS asks for three things: Claude Console access with the Admin role, the ability to ask for higher rate limits, and permission to create telemetry destinations.

*Console access.* The IAM action is `aws-external-anthropic:AssumeConsole`. Workspace-scoped policies will not confine the resulting session, because a Claude Console session covers the entire organization and certain pages skip IAM action checks. There, either role (Admin or Developer) reveals usage, cost, and rate limits for the whole organization, regardless of the engineer's IAM policies.

*Admin role.* Admin adds more. The engineer would see request metadata on the **Logs** page and could change settings outside IAM, such as the spend limit of the organization and of every workspace. Approve only if this person may see and act on the whole organization.

*Rate limit requests.* Looking at limits on the **Rate limits** page bypasses IAM action checks, but **Request higher limits** is checked. Seeing the button takes the Admin role plus `ListAccountRateLimitIncreaseRequests`, and sending a request takes `CreateAccountRateLimitIncreaseRequest`. The two actions have no public API route and are account-scoped, so a statement whose `Resource` is a workspace ARN does not grant them. They need `Resource: "*"`.

*Telemetry destinations.* A destination is able to export telemetry from every workspace, in every region, of the organization. `CreateAccountTelemetryDestination` and `UpdateAccountTelemetryDestination` should go only to principals trusted with all of that telemetry.

*Outcome.* All three items reach past the engineer's single workspace, so the request is returned for a decision on organization-wide access.